When a Claude API feature sits behind an `anthropic-beta` header, C# code has to switch both its import and its client path. In the Anthropic C# SDK the two choices pair up as follows:

```csharp
// Non-beta: call client.Messages.Create
using Anthropic.Models.Messages;
```

```csharp
// Beta: call client.Beta.Messages.Create
using Anthropic.Models.Beta.Messages;
```

Each namespace defines its own `MessageCreateParams`, so the one to use is the one matching the call. The request's general structure carries over, and a beta feature goes through `client.Beta.Messages.Create` with the `Anthropic.Models.Beta.Messages` types.